Kling 3 Pro, according to the QuickDesign skill for the @quickdesign/cli tool, is cheaper than Seedance 2.0 R2V (Seedance's reference-to-video model) at most durations, though not necessarily all. The lower price comes with three gaps. Kling 3 Pro has no reference grammar, meaning prompt tags such as `@Image1`; it has no audio-continuity primitive for carrying one voice across clips; and it has no native voice generation that matches Seedance quality.